**New to prompt caching on the Claude API. If I edit my system prompt or flip citations on, what do I lose?**

You keep the cached tool definitions and lose the rest. The prompt cache has three tiers in order: tools, system and messages. These changes invalidate the system and messages tiers while leaving the tools tier intact:

- editing the system prompt content
- changing `speed`
- toggling web search
- toggling citations

In a long conversation, that means the cached history is lost along with the system prompt. If citations or web search are switched on for one request and off for the next, each flip invalidates both tiers again, so hold these settings steady across requests that should share a cache.